Priya, a backend engineer, has been fixing small bugs in Model Context Protocol (MCP) repositories and keeps seeing people with different titles. She wants one place that explains who can do what and how someone moves up.

The MCP Contributor Ladder answers that. It defines the project's six contributor roles: Contributor, Member, Maintainer, Core Maintainer, Lead Maintainer and Community Moderator. For each role it states what is required and what is granted, and it describes how people move between roles. Priya can find her current role, Contributor, and read the requirements for the next one, Member.

The ladder was adopted by SEP-2148, a Specification Enhancement Proposal (SEP). If Priya thinks a rule in it should be different, the route is a Process SEP, which is how the ladder is changed.